**The parser that assumed a first block**

After weeks of testing on Claude Fable 5.2 (`claude-fable-5-2`) at `high` effort, a home-brewing assistant went live. Its code always read a reasoning summary first and the reply second. It crashed when a user typed "got it" and the response carried no reasoning.

The app uses adaptive thinking on the Claude API, where Claude determines per request whether to think before answering. One conversation can hold turns with thinking and turns without it. The bug stayed hidden because Claude Fable 5.2 thinks before almost every reply at `high` effort and higher, and "almost every" leaves exceptions. The code should check whether a thinking block is present in each response, show the summary when there is one, and go straight to the answer when there isn't.